`initialMessageParams(...)` is the `ToolRunnerCreateParams` builder method that receives the first request for the Java SDK's tool runner, a beta helper that runs Claude's tool calls on the Claude API. Its argument is a `MessageCreateParams` holding the model, token limit, user message and tools. The outer builder also takes `.maxIterations(10L)` to bound the loop, and the built object goes to `client.beta().messages().toolRunner(...)`, which returns a `BetaToolRunner`.

```java
BetaToolRunner runner = client.beta()
    .messages()
    .toolRunner(ToolRunnerCreateParams.builder()
        .initialMessageParams(MessageCreateParams.builder()
            .model(Model.CLAUDE_OPUS_5_6)
            .maxTokens(1024)
            .addUserMessage("Give me a detailed weather report for every major US city.")
            .addTool(getWeather)
            .build())
        .maxIterations(10L)
        .build());
```